**`github`, `gitlab` and `public_git` marketplaces reject direct changes**

A marketplace whose source is `github`, `gitlab` or `public_git` gets its plugins by synchronization from a connected Git repository, and that limits what can be done to it in Claude Enterprise. It accepts no uploads at all. Its plugins also cannot be deleted with the Plugins API's `DELETE /v1/organizations/plugins/{plugin_id}` endpoint. Both limits have the same cause: the next synchronization would reverse the change. Adding, updating or removing such a plugin means changing the repository.